**Cache read discount by Claude model? Need percentages.**

A prompt cache read is charged as a percentage of the model's base input price, and there are three tiers:

| Share of base input price | Models |
| :---- | :---- |
| 2.5% | Claude Fable 5.2, Claude Fable 5.1, Claude Mythos 5.2, Claude Mythos 5.1 |
| 5% | Claude Opus 5.6, Claude Opus 5.5, Claude Sonnet 5.6, Claude Sonnet 5.5 |
| 10% | Other models |

Apply the share to each model's own input rate. Claude Fable 5.2 at $8 per million input tokens works out to $0.20 per million cached tokens read, and Claude Sonnet 5.6 at $2 works out to $0.10. No single percentage holds for every Claude model, so look up the tier per model.